The `anthropic_workspace` resource belongs to the Anthropic Terraform provider, which is in public beta and is installed from the source address `anthropics/anthropic`. Each instance of the resource manages one Workspace in an Anthropic organization. A single argument is required: `name`, a String holding the name of the Workspace. Six further arguments are optional: `data_residency`, `deletion_protection`, `display_color`, `external_key_id`, `tags` and `user_profile_id`.

```terraform
resource "anthropic_workspace" "example_workspace" {
  name = "Workspace Name"
}
```